**I thought the removal object for workspace members in the Claude API carried only the user's ID. Does it include anything else?**

It includes two more fields. The `MemberRemoveResponse` object of the Claude API's Workspace Members resource has three fields in total:

- `type` is the deleted object type. For Workspace Members it is always `"workspace_member_deleted"`, which is also its default.
- `user_id` is a string holding the ID of the User.
- `workspace_id` is a string holding the ID of the Workspace.

So `MemberRemoveResponse` identifies both the User and the Workspace, along with the kind of object that was deleted. Code that checks `type` for Workspace Members should compare it with the exact string `"workspace_member_deleted"`.